**What does each part of this `ant` command do?**

*Found it in an onboarding note and I'm new to both Bedrock and the CLI. Is it global or regional?*

```bash
ANTHROPIC_BEDROCK_REGION=us-west-2 ant messages create \
  --model us.anthropic.claude-opus-5-6 \
  --max-tokens 1024 \
  --message '{role: user, content: "Hello, world"}'
```

It's regional. The command uses the `ant` CLI to send one message to Claude over Amazon Bedrock's US regional endpoint (CRIS). `ANTHROPIC_BEDROCK_REGION=us-west-2` names the AWS region, which the `us.` prefix covers. `--model` carries the Bedrock model ID, and its `us.` prefix is what selects US routing; `global.anthropic.claude-opus-5-6` would select the global endpoint. `--max-tokens 1024` sets `max_tokens`, and `--message` supplies the user turn. If you substitute a Claude model numbered 4.6 or lower, it needs an earlier API version, because those models don't support `2026-10-21` on Bedrock.